**Q: What does `anthropic_rbac_role_permissions` actually return?**

It returns a read-only list named `items`. This data source belongs to the Anthropic Terraform provider, which is in public beta, and it reads the permissions of one RBAC Role. Every item has two attributes. The `action` string is the action that the permission grants on the resource, and the `resource` object is what the permission applies to.

Read the two together, because the vocabulary of `action` depends on the kind of resource. An `organization` grant can carry a product-feature entitlement such as `chat`, while a `connector_tool` grant carries `use` or `always_allow`, and a `connector_scope` grant carries `grant`.